You respond to an idle thread, a call on it still needs your answer, and the thread goes idle again with its scripts intact. In a Claude Managed Agents (beta) session with async tools, this sequence can result from an error that came as the server started to run the thread again: an `exhausted` error from outside a model request, which is a `session.error` event whose `retry_status` has the type `exhausted`. The remaining call explains why the new idle event carries `requires_action` a second time and not `retries_exhausted`.